Persona, Anthropic's verification partner, collects and holds the ID and selfie that a user submits for Claude identity verification. The images are not held on Anthropic's systems. All data passing through and to Persona is encrypted in transit and at rest. Anthropic can access verification records through Persona's platform when needed, for example to review an appeal, but it does not copy or store those images itself.